**Four tools finished at different times: how to send the output**

Suppose a Claude API response requested four tools and the application ran them all. Sending each output in its own turn is the wrong format, and such a history is the likely explanation when Claude later calls tools sequentially instead of in parallel. Collect the four outputs and send them together in one user message, with each `tool_use` block answered once and no text placed before the first result. The content block that carries each output is `tool_result`.